`claude_organization_settings_updated` is an activity type in the Claude Compliance API that records that organization settings were updated. It is one of the values accepted by the `activity_types[]` filter on `GET /v1/compliance/activities`, the paginated list of activities for the authenticated tenant. The additional fields returned for the type are described in the response's `data` schema.

```
GET /v1/compliance/activities?activity_types[]=claude_organization_settings_updated
```